**A Reviewer's Questions About a Task 3 Valuation**

The anthropics/financial-services repository says its agents' outputs are staged for human sign-off. These questions cover what a reviewer can expect from Task 3 (Valuation Analysis) of the equity-research plugin's initiating-coverage skill.

*Which file holds the written analysis?* It is `[Company]_Valuation_Analysis_[Date].md`, 4-6 pages long. After an executive summary with the price target come the discounted cash flow (DCF) analysis with sensitivity table (1 page), comparables with statistical summary (1 page), precedent transactions if applicable (0.5 page), valuation summary and football field range chart (0.5 page), investment recommendation (1 page), and catalysts and risks (1 page).

*What should the DCF page satisfy?* The weighted average cost of capital (WACC) needs documented components, and unlevered free cash flow must be properly calculated from EBIT. Terminal value should be under 70% of total enterprise value (EV). The enterprise-to-equity-value bridge must be correct and the share count diluted, not basic.

*How many peers are expected?* The checklist calls for 5-10, each with a documented reason for selection. Data carries its source and date, and specific factors support any premium or discount.

*Can the statistical summary be skipped?* No. The max, 75th percentile, median, 25th percentile and min summary is marked mandatory.

*Which multiple is appropriate?* EV/EBITDA suits mature companies, while EV/Revenue suits high-growth ones.

*Which sanity checks must have been run?* Claude is told to always perform seven: historical multiple, peer comparison, implied growth, market cap reasonableness, terminal value, WACC reasonableness and implied returns.